Getting everyone on a month-end close to use one version, one threshold, one format and one voice for variance commentary starts with capturing the team's practices in Claude Cowork. A user can turn a completed task into a new skill or adjust the Finance plugin's existing one by asking:

```
Make what we've done in this task so far into a skill, or edit the /variance-analysis skill with my feedback.
```

The thing to share with teammates afterward is that customized skill.